**Friday's question, Monday's answer**

A factory's purchasing tool has an agent compare supplier quotes. Midway through, the job needs something from the company's own client, which replies only after a buyer signs off. The buyer left on Friday, and by Monday the job had expired.

The comparison is a workflow run in Claude Managed Agents (beta), meaning the server's execution of a multi-agent program that the agent wrote. A run has a lifetime limit, which the agent can set when it starts the run. Time spent waiting on your client counts toward that limit. A pause doesn't stop the lifetime from passing either, so a run that stays paused, for example at the session's budget, can end like this:

```json
{"type": "error", "error": {"type": "timeout_error", "message": "..."}}
```

That value is the `result` on `workflow_run.status_ended`. Keep slow human waits and long pauses inside the run's lifetime.